**Q: My MCP server wants pre-issued tokens under its own authorization scheme name. I figured a `static_bearer` credential in the Claude Managed Agents vault would let me set the scheme, unlike `mcp_oauth`. Correct?**

Not according to the README of the Sentry triage quickstart in anthropics/claude-quickstarts. It states that the Managed Agents vault presents every MCP credential the same way, `mcp_oauth` and `static_bearer` alike:

```
Authorization: Bearer <token>
```

Neither credential type has a field for a different scheme, so choosing `static_bearer` does not change the header. The README raises this as a known limitation for Sentry's hosted MCP server, and says the same gap applies to any MCP server that uses a non-`Bearer` scheme for pre-issued tokens. Your server fits that description.